**Briefing: federal income tax rates in the tax-season-organizer skill**

Anthropic's Small Business plugin includes tax-season-organizer, a skill whose reference file calculation-assumptions.md lists these federal income tax brackets for a single filer in the 2025 tax year:

| Taxable income | Rate |
|---|---|
| USD 0 – USD 11,925 | 10% |
| USD 11,926 – USD 48,475 | 12% |
| USD 48,476 – USD 103,350 | 22% |
| USD 103,351 – USD 197,300 | 24% |
| USD 197,301 – USD 250,525 | 32% |
| USD 250,526 – USD 626,350 | 35% |
| Over USD 626,350 | 37% |

**The shortcut for rough estimates.** Claude is told to apply a single effective rate when only a rough figure is wanted. Unless the user gives more information, that rate is 22% for most small-business owners, and the output must call out the assumption.

**The income figure.** For the tax calculation, the skill defines adjusted net income as net profit, minus half of self-employment (SE) tax, minus the qualified business income (QBI) deduction if applicable. The QBI deduction, worth up to 20% of qualified business income, matters to many small businesses, but the base estimate omits it and leaves it for the accountant to apply.

**The shelf life.** The brackets, like every other rate, wage base and due date in the file, are 2025 figures. The method stays valid while the numbers go stale. For any other tax year, Claude should not silently reuse them or make up substitutes. It should tell the owner that the figures are from 2025 and that the owner can either supply current numbers or treat the output as a rough shape until the accountant puts the real figures in.